**`~/.aws/credentials`, `~/.kube/config`, and other home-directory credential files**

The following home-directory paths hold credentials. Exclude or sanitize them before mounting a directory for a Claude Code or Agent SDK agent, since even read-only access can expose them.

| File | Risk |
| - | - |
| `~/.git-credentials` | Git passwords/tokens in plaintext |
| `~/.aws/credentials` | AWS access keys |
| `~/.config/gcloud/application_default_credentials.json` | Google Cloud ADC tokens |
| `~/.azure/` | Azure CLI credentials |
| `~/.docker/config.json` | Docker registry auth tokens |
| `~/.kube/config` | Kubernetes cluster credentials |